A trainee estimator at a restoration firm spends most of his day on the individual entries in an estimate: finding the right one, checking its price, adding it and revising it later. He asks his supervisor whether the assistant that they are considering handles that level of detail.

Those entries are line items, and the Verisk XactRestore plugin, which connects Claude to Verisk's XactRestore, has seven tools for them. Two are named as searches: SearchConstructionLineItemsCatalog and SearchConstructionLineItemsInGroup. Two start with Get: GetConstructionLineItemPricing and GetConstructionLineItemAvailableActivities. The last three are named for changes to an estimate: AddConstructionLineItemsToEstimate, UpdateConstructionEstimateLineItems and ArchiveConstructionEstimateLineItems. Construction line items are the largest group among the plugin's 18 tools. According to its Claude marketplace listing, the plugin is powered by Xactware's pricing and material data.